**My Canva design is drafted and I'd like a critique I can act on. I believe the Automations.app plugin for Claude ranks its feedback by priority. Correct?**

Correct, going by the plugin's listing. The canva-design-review skill in Canva Design Skills - Automations.app is described in the Claude marketplace as "Review a Canva design with specific, prioritized and actionable feedback." Automations.app names three qualities for that feedback: it is specific, it is prioritized, and it is actionable. The skill is one of twelve independent Canva design workflows in the plugin. Narrower checks have their own skills: canva-accessible-layout audits readable text, contrast, structure and alternatives, and canva-brand-kit-review reviews a Canva Brand Kit.